A developer at a furniture-resale marketplace tried to swap the secret that keeps the cluster connected to Anthropic. She bumped a version number in her settings and ran an ordinary upgrade, yet the old secret remained.

Her Claude Platform MCP tunnel (research preview) uses the Anthropic Helm chart with programmatic access, where a setup component fetches the tunnel token. On upgrades, that component re-runs only when forced. Rotating the token therefore takes two actions: increment `tunnel.tokenVersion` in `values.yaml`, and add `--set setup.force=true` to the upgrade.

```bash
helm upgrade mcp-tunnel \
  oci://us-docker.pkg.dev/anthropic-public-registry/charts/mcp-tunnel \
  --version 2.1.0 \
  -n mcp-tunnel \
  -f values.yaml \
  --set setup.force=true
```

She has no API token to revoke afterward, because the setup component authenticates with Workload Identity Federation. The forced re-run reuses the tunnel ID stored in the `mcp-tunnel` Secret and never creates a second tunnel.